**Q: I'm new to Zoom development. My app shows who's in a meeting, and the screen should update as people come and go. I assumed server webhooks were the pattern meant for that. Correct?**

Not according to the Zoom plugin for Claude. Its guide "Retrieve Meeting Details and Subscribe to Events" assigns in-meeting participant events and real-time UI updates to Pattern 3, client-side SDK events, which come through Zoom's Meeting SDK. The skill chain is `zoom-rest-api` → `zoom-meeting-sdk`. The guide positions webhooks differently, for account-level event monitoring and backend processing. A participant list that refreshes live inside your interface fits the client-side SDK pattern, where events cover only the meeting that was joined.